For a model provider to review Claude Desktop actions through an LLM gateway, two items must reach it intact and two must come back intact. On the way out, they are the `safeguards` field and the `anthropic-beta` header's dated `dangerous-tool-use` value. On the way back, they are `safeguard_results` and each `tool_use` block's `id`. A gateway sees the same parts from Claude tab sessions in **Manual** mode too. Leaving all four unchanged is what Auto mode checks require of the gateway.